A game studio's tools engineer calls his plugin catalog `_studio tools`, and `claude plugin validate` fails it.

The culprit is the top-level `name` in the Claude Code `marketplace.json`, the file that defines a plugin marketplace. This identifier may contain only letters, digits, `.`, `_`, and `-`. Its first character has to be a letter or digit, and `..` is not allowed in it. His choice breaks the rules twice, with a leading underscore and a space. Validation fails such names because Claude Code can't install plugins from a marketplace that uses one. The name also must not be a reserved one, such as `claude-plugins-official`, `inline`, or `builtin`.

He switches to `studio-tools`. His teammates type that name after the `@` in a plugin id when they install, so the `level-lint` plugin becomes `level-lint@studio-tools`.